**`platform.claude.com/keys/workload-identity`**

`platform.claude.com/keys/workload-identity` is the address of the Workload identity page in the Claude Console, where Workload Identity Federation for an EKS cluster is configured. Clicking **Connect workload** and choosing the **AWS** tile launches a wizard that registers the federation issuer, creates a service account and creates the federation rule. The issuer and rule take identical values in this wizard and in requests to the Admin API.